**Q: Am I right that the Zoom plugin puts the Claude chatbot sample in the middle difficulty tier? What else is at that level?**

Yes. The Team Chat samples reference in the Zoom plugin for Claude (in Anthropic's knowledge-work-plugins repository) rates zoom-chatbot-claude-sample Intermediate, and it is one of six Zoom Team Chat samples with that two-star rating. Each is listed with what it is best for:

- zoom-chatbot-claude-sample: the LLM (large language model) integration pattern
- unsplash-chatbot: API integration plus a database
- zoom-cohere-chatbot-sample: Cohere LLM integration
- zoom-cerebras-chatbot-sample: Cerebras LLM integration
- zoom-team-chat-shortcut-sample: shortcuts and UI elements
- rivet-javascript-sample: Rivet SDK usage

Three of the six connect a bot to a language model, using Claude, Cohere or Cerebras. All six are written in Node.js.